An agent scope, in @Claude's configuration model, is an agent overlay bound to a specific Slack surface. (An agent is @Claude's unit of identity, owning sessions and carrying configuration.) The `config-guide` skill of Anthropic's claude-tag-troubleshoot plugin describes two kinds. A workspace agent scope applies to every channel in one Slack workspace. A channel agent scope applies to exactly one channel.